**Two documents that describe Claude Opus 4.8: the system prompt and the system card**

The names are similar, but the system prompt and the system card for Claude Opus 4.8 are separate publications with separate contents.

The system prompt is the one that Claude Opus 4.8 uses on claude.ai and in the Claude apps. Anthropic publishes it among the system prompt release notes in the Claude Platform documentation, at https://platform.claude.com/docs/en/release-notes/system-prompts/overview#claude-opus-4-8. A developer who wants to read the prompt behind the model in those apps goes there.

The system card is a report about the model. It sets out the safety evaluations and the deployment decisions for Claude Opus 4.8, and it is hosted on Anthropic's main website at https://www.anthropic.com/claude-opus-4-8-system-card.

A third kind of question concerns time: what the model's lifecycle status is and what has been committed about its retirement. That belongs to the Model deprecations page, https://platform.claude.com/docs/en/about-claude/model-deprecations, which gives lifecycle status and retirement commitments for every Claude model. Claude Opus 4.8 was released on May 28, 2026, has the status Active (legacy), and retires not sooner than May 28, 2027.

The three references differ in scope. The system card covers Claude Opus 4.8 by name, the system prompt entry applies to that model on claude.ai and the Claude apps, and the deprecations page spans the whole family of Claude models.